**What goes wrong when a piece of a Claude bash tool backend is left out**

A minimal Python backend for Claude's bash tool (`bash_20250124`) has a `BashSession` class with three methods and a handler that calls them. `__init__` opens one long-lived bash process through `subprocess.Popen` with piped `stdin` and `stdout` and `text=True`. `execute_command(command)` returns a command's output as a single joined string. `restart()` kills the process, waits, and calls `__init__` anew. Removing parts one at a time shows what each is for.

*Leave out the sentinel.* The sentinel is a line that marks the end of one command's output:

```python
sentinel = f"__CLAUDE_BASH_DONE_{uuid.uuid4().hex}__"
self.process.stdin.write(f"{command}\necho {sentinel}\n")
self.process.stdin.flush()
```

The reader stops at the first stdout line containing it and omits that line. Without it, the reader has no stopping point, because the pipe of a living process never reaches end-of-file. A new value is generated per call.

*Leave out the restart branch.* Claude can set `restart` instead of sending a command. The handler tests `content.input.get("restart")`, calls `bash_session.restart()` and reports "Bash session restarted". Only when the field is unset does it hand `content.input.get("command")` to `bash_session.execute_command`.

*Leave out a result.* Each `tool_use` block named `bash` needs its own entry, `{"type": "tool_result", "tool_use_id": content.id, "content": result}`, whichever branch ran. All entries go back together in the next `user` message.

*Leave out the timeout.* The minimal class already lacks one. A hung command never lets its sentinel arrive, so the session stays blocked. A complete backend times out, kills the shell and all processes it started, and restarts the session.